To derive a PKCE (Proof Key for Code Exchange) code challenge on Android, an app takes the SHA-256 hash of its code verifier's bytes and encodes the result in Base64. The Zoom plugin's PKCE guide, in Anthropic's knowledge-work-plugins repository, applies `Base64.URL_SAFE or Base64.NO_WRAP or Base64.NO_PADDING` to the hash, exactly as it does to the verifier. Hashing is handled by `java.security.MessageDigest`. Both strings come back together as a `Pair<String, String>` from the Kotlin function named `generatePKCE()`.

```kotlin
fun generatePKCE(): Pair<String, String> {
    val bytes = ByteArray(32)
    SecureRandom().nextBytes(bytes)
    val verifier = Base64.encodeToString(bytes, 
        Base64.URL_SAFE or Base64.NO_WRAP or Base64.NO_PADDING)

    val digest = MessageDigest.getInstance("SHA-256")
    val hash = digest.digest(verifier.toByteArray())
    val challenge = Base64.encodeToString(hash,
        Base64.URL_SAFE or Base64.NO_WRAP or Base64.NO_PADDING)

    return Pair(verifier, challenge)
}
```